Twenty-six runs a year and 24 runs a year are different schedules. The first is biweekly pay, issued every two weeks; the second is semimonthly pay, on the 15th and the month's last day. An owner who says "twice a month" after a period covering the 1st through the 14th should be asked which one is meant, with no assumption made. This guidance for Claude, along with the observation that the two are constantly confused, comes from the payroll-prep skill in Anthropic's Small Business plugin.